**`event.id` as the deduplication key across history and stream**

`event.id` is what a Python client for Claude Managed Agents stores to avoid acting on an event twice. A stream delivers only new events, so the client opens the stream first and then lists the history, keeping events that have `processed_at`:

```python
with client.beta.sessions.events.stream(session.id) as stream:
    history = [e for e in client.beta.sessions.events.list(session.id) if e.processed_at]
```

One event can therefore appear in the history, on the stream, and again after each reconnect. The handler filters the repeats:

```python
if event.id in seen:
    return False
seen.add(event.id)
```

The same pattern recovers events from before the first connection and from gaps between connections.